An engineer at a machining plant is reading through a manufacturing plugin before the team installs it. She wants to know whether each skill decides for itself what to show in chat and where to keep its files, or whether one rulebook governs them all.

In Claude for Manufacturing, a plugin in the GitHub repository anthropics/claude-plugins-official, one file sets this behavior: `plugins/claude-for-manufacturing/shared/replies.md`. It is shared across every skill and holds four rules about what goes in front of the person and where things are kept. The file's title names the four areas: documents, records, memory and names. Since every skill follows that file, she can read it once and learn how replies are meant to look whether a skill is quoting a job or reporting the morning numbers. The plugin's README describes it as a reference implementation that is not actively maintained.